**Headers for retrieving a local session**

The retrieve local session endpoint of the Claude Compliance API accepts two string headers: `anthropic-version`, and `x-api-key`, which is optional. A request can authenticate with a Bearer token in the `Authorization` header, as in this call, which sets the version to `2026-10-21` and reads the key from the environment variable `ANTHROPIC_COMPLIANCE_API_KEY`:

```bash
curl https://api.anthropic.com/v1/compliance/apps/sessions/local/$LOCAL_SESSION_ID \
    -H 'anthropic-version: 2026-10-21' \
    -H "Authorization: Bearer $ANTHROPIC_COMPLIANCE_API_KEY"
```